Cuteness is represented somewhere in the numbers that a large language model such as Claude assigns to the token "cat", but no axis is explicitly named "cuteness". The axes are unlabeled because the model invents or discovers them while it trains, and some may stand for ideas that human language has no fitting word for. They are the dimensions of an embedding. Working out their meaning is one focus of the field called interpretability research.